A computer science student is staring at the Visual Studio Installer and its long grid of checkboxes. His capstone project uses the Zoom Meeting SDK on Windows, his laptop has little free disk space, and he would like to tick only what the project needs.

Visual Studio calls these installable bundles workloads. The Meeting SDK Windows reference in the partner-built Zoom plugin for Claude, published in Anthropic's knowledge-work-plugins repository, names the ones to select:

- Desktop development with C++
- Windows 10/11 SDK
- C++ CMake tools (optional, for CMake projects)

The first two are required. The third depends on how he builds. The reference offers two routes, configuring a C++ Console Application through Visual Studio's project properties or using a `CMakeLists.txt` template, and the CMake tools are meant for the second. If he sticks with project properties, he can leave that box empty.